**`cost.total_duration_ms`, `cost.total_api_duration_ms` and line counts**

`cost.total_duration_ms` in Claude Code's status line JSON is the total wall-clock time the session has been running, in milliseconds. It accumulates across resumes and leaves out time while the session isn't running. `cost.total_api_duration_ms` is the total time spent waiting for API responses, also in milliseconds. `cost.total_lines_added` and `cost.total_lines_removed` count lines of code changed. The status line script receives all four on stdin.

```json
{
  "cost": {
    "total_duration_ms": 45000,
    "total_api_duration_ms": 2300,
    "total_lines_added": 156,
    "total_lines_removed": 23
  }
}
```